Kofi administers developer laptops at a research lab. He restricted folders and network hosts for Claude's coding sessions, then noticed that a researcher had added a locally running MCP (Model Context Protocol) server to her setup. He assumed his limits covered it as well.

That assumption doesn't hold in Code, the embedded Claude Code interface in Claude Desktop on third-party (3P). The folder and network limits, set with keys such as `allowedWorkspaceFolders` and `allowedEgressHosts`, reach shell commands through a sandbox. Three kinds of things run outside that sandbox: hooks, local MCP servers, and mods. The limits on shell commands therefore depend partly on what runs outside it. Kofi's setup needs a separate step, which is to limit which hooks, local MCP servers, and mods run in Code sessions, in addition to keeping the sandbox limits he already deployed.